**Three IDs behind a rendered component**

Rendering a component in the anthropics/claude-agent-sdk-demos email agent means answering three questions: which template to draw, which stored UI state to bind, and how to tell this render apart from others. The specified TypeScript design answers them with the strings `componentId`, `stateId` and `instanceId`, in that order. An object holding those three fields has the type `ComponentInstance`. A spending chart bound to the financial dashboard state is one example:

```typescript
{
  instanceId: `comp_${Date.now()}`,
  componentId: 'spending_chart',
  stateId: 'financial_dashboard'
}
```